A course producer records lessons with her own camera and wants them added to Zoom as short videos. Her developer needs to know which requests send a file up, and whether a file can be sent in parts.

The Zoom Clips API has three operations under its Upload tag, all using POST, according to the Clips reference in the partner-built Zoom plugin for Claude:

```
POST /clips/files
POST /clips/files/multipart
POST /clips/files/multipart/upload_events
```

The first uploads a clip file and has the operation ID `UploadClipFile`. The second uploads clip multipart files and has the operation ID `UploadIqMultipartClipFile`. The third both initiates and completes the multipart file upload for a clip, so the multipart route involves `/clips/files/multipart/upload_events` as well as `/clips/files/multipart`. The developer should check the Zoom API Hub operation pages for the exact scopes before implementation.